The router in the support-desk example of Anthropic's single-agent-loop-kit has no data tools. After the 2026-10-09 as-tool run made the `diagnostics` subagent callable as a tool, the only thing the router could compare the tool's conclusion with was the result's own `evidence` list. Adding `lookup_error_code` to the router would have counted as a second change in a session limited to one. The run's plan therefore lists as skipped an instruction from step 4 of the kit's process: have the main agent verify the conclusion against cheaply readable data.